**How do I delete a dream from Rust? I can create one with the Anthropic SDK, but I can't find the call to remove or edit it.**

The Anthropic Rust SDK (anthropic-sdk-rust) has no delete or update method for dreams. The beta `client.beta().dreams()` group has five methods, and each takes its own params type:

| Method | Endpoint |
| --- | --- |
| `create(DreamCreateParams)` | `POST /v1/dreams` |
| `retrieve(DreamRetrieveParams)` | `GET /v1/dreams/{dream_id}` |
| `list(DreamListParams)` | `GET /v1/dreams` |
| `archive(DreamArchiveParams)` | `POST /v1/dreams/{dream_id}/archive` |
| `cancel(DreamCancelParams)` | `POST /v1/dreams/{dream_id}/cancel` |

The two actions you can take on an existing dream are `archive` and `cancel`, and both are POST requests to a sub-path of the dream's ID. Awaiting `list` returns `Page<BetaDream>`. Awaiting `create`, `retrieve`, `archive` or `cancel` returns a single `BetaDream`.